**Developer here. Is the Customer.io connector only for marketers, or can Claude do integration work too?**

It covers technical setup as well as marketing tasks. With the Customer.io connector from the Claude marketplace, Claude can set up integrations with your data warehouse, your CRM, and other tools, and it can add the SDKs to your apps. The connector's listing names these among the things Claude can do today, alongside building automations, broadcasts, and newsletters, creating segments, working with customer profiles, and publishing emails in Design Studio. Claude reaches your Customer.io accounts and workspaces through OAuth, with read, write, and delete access.